A small agency builds chat assistants for restaurants and sets up a separate area in its Anthropic organization whenever a project goes live. The steps live in a checklist, and the step that gives the assigned engineer access often gets forgotten.

Two Admin API calls replace the checklist: one creates a workspace and one adds a member to it. In the Python SDK (releases from August 26, 2026 on):

```python
ws = client.beta.organization.workspaces.create(name="Production")
client.beta.organization.workspaces.members.add(
    ws.id, user_id="user_...", workspace_role="workspace_developer"
)
```

The `create` call returns the new workspace, and its `id` goes in as the first argument of `members.add`. The engineer is identified by `user_id`. The role inside the workspace is passed as `workspace_role`, with the value `"workspace_developer"`, which is spelled differently from the organization-level `role="developer"`. An Admin API key in `ANTHROPIC_API_KEY` authenticates the default `client`.